**Following a Claude Security knowledge document through the activity feed**

To see what happened to a knowledge document, such as the threat model of a Claude Security scan project, query the Claude Compliance API activity feed at `GET /v1/compliance/activities`. The feed separates four events. Creation is logged as `claude_security_knowledge_document_created`, a change as `claude_security_knowledge_document_updated`, removal as `claude_security_knowledge_document_deleted`, and the return of an earlier version as `claude_security_knowledge_document_version_restored`. The `activity_types[]` query parameter filters the feed by type:

```
GET /v1/compliance/activities?activity_types[]=claude_security_knowledge_document_updated
```